A bulleted list in a Word file generated with the `docx` JavaScript library starts from a named definition. That definition holds a `reference` name and a `levels` array. In the example from `docx-js.md`, the docx skill tutorial of the resume-generator demo in anthropics/claude-agent-sdk-demos, level 0 uses a "•" marker, left alignment, and an indent of `left: 720` with `hanging: 360`:

```javascript
{ reference: "bullet-list",
  levels: [{ level: 0, format: LevelFormat.BULLET, text: "•", alignment: AlignmentType.LEFT,
    style: { paragraph: { indent: { left: 720, hanging: 360 } } } }] }
```

Definitions of this kind go in the Document's `numbering: { config: [...] }` array.